Knowing which change fixed a poor Claude result requires altering only one thing per try. Before touching any setting, a user should confirm that Claude received what the task required through the prompt and the attached files. Once the inputs check out, two settings in the model menu remain, and Anthropic recommends taking them in turn. Effort, which governs how hard the model works, is the one to change first, ahead of the model itself.